A prompt engineer, Noor, wants to watch a coding agent work on her own machine without building a container or filing a ticket first.

Anthropic's archived repository riv2025-long-horizon-coding-agent-demo has a local mode for this. Its onboarding guide gives these commands, where `canopy` names the project, the set of prompts under `prompts/canopy/`:

```bash
# Install Python dependencies
pip install -r requirements.txt

# Run agent locally against a project
make launch-local PROJECT_NAME=canopy

# Or run directly
python claude_code.py --project canopy
```

After the install step, Noor picks either the `make` target or the direct Python call. Local mode has no GitHub integration and no AgentCore, the AWS-managed container environment used for cloud runs. It runs the Claude SDK directly. The guide lists `ANTHROPIC_API_KEY` as a secret needed only for local runs, not for Bedrock.